Before committing to a plan, a person can examine it at other scales: find the smallest real test that is able to fail, work out the multiple at which the plan breaks, roll out isolated parts in waves, and run a runaway check on any automation that acts alone. Those four angles are what a Claude marketplace listing on claude.com gives as the subject of a plugin by Lex from SigmaStudioz, titled "What If the Scaler Built This."